Runners are the components an organization deploys in order to use Claude Code self-hosted environments, the option for running sessions on its own infrastructure. Each runner is a long-lived process. Its job is to pick up sessions and to start a Claude Code process for each session it takes. Organizations deploy them as a set.